**Q: New IT admin here. What do I actually do to get centrally authorized connectors working in Claude, and what will employees have to do?**

Setting up Claude's enterprise-managed authorization involves two actions by the organization. You connect your identity provider, the system that governs your employees' access, to Claude. Then you choose which MCP (Model Context Protocol) connectors to enable for your organization. From the employee's side, the connectors are already there when they log in. They do not go through the individual authorization step that each user had to complete before this feature existed.